An engineer who has deployed the tunnel stack on a Linux host with Docker Compose, had an Owner add the MCP servers as custom connectors in claude.ai, and passed the test tool call may wonder whether anything must be torn down. The tunnel stays while it is still wanted. Only when you have no further need for the Claude Enterprise MCP tunnel do you perform the cleanup step and remove the tunnel.